Every one of 20 inventory rows can be confirmed while the evidence behind them still holds flaws, and 7 such defects turned up in one toml port. Some citations were off by one. One row said Python and JS "misbehave identically", yet Python raises TypeError there while JS silently does nothing. Amendment A1 to the rulebook, a Symbol brand, came from a dynamically created sentinel class marked UNKNOWN because TypeScript cannot express it. These findings came from the skeptic round of Step 1 in Run 1 of the Claude Code Migration Kit.